# Troubleshooting: events from a custom Claude Code channel don't reach the session

A channel is an MCP server that pushes events such as webhooks or chat messages into Claude Code. Channels are in research preview, and a Team or Enterprise organization must explicitly enable them. When a channel that you wrote seems silent, work through these checks.

**Was the session started with the development flag?** During the research preview, custom channels are absent from the approved allowlist. Local testing uses `--dangerously-load-development-channels`, for example `claude --dangerously-load-development-channels server:webhook` for a server registered as `webhook`.

**Can Claude Code find the server?** Claude Code spawns the channel as a subprocess on the same machine, and the MCP config tells it how. A relative path such as `./webhook.ts` belongs in a project-level `.mcp.json` in the same directory as the server file. An entry in the user-level `~/.claude.json` needs the full absolute path, which lets the server be found from any project.

**Does the server meet all three requirements?**

- It declares the `claude/channel` capability. This declaration is what prompts Claude Code to register a notification listener.
- It emits events with the method name `notifications/claude/channel`, spelled exactly that way.
- It connects over the stdio transport, which is how Claude Code communicates with the subprocess.

**Do events arrive, but Claude has no guidance for them?** Review the server's `instructions` string, which Claude Code hands to Claude as context when the server connects. The string should say which events to expect, whether Claude should reply, and how to route a reply when one is wanted.